SonarQube Agent Plugins, a Claude marketplace plugin that connects SonarQube code quality and security analysis to Claude Code, provides three things according to its listing. The first is a set of namespaced slash commands. The second is a guided skill for setting up the SonarQube CLI, the SonarQube command-line interface. The third is a startup check for CLI wiring.